An administrator named Rafael maintains two TypeScript scripts against Claude on Google Cloud. One sends messages; the other only calls organization-wide endpoints. He wonders whether both need the identifier that starts with `wrkspc_`.

Both scripts use the `AnthropicGoogleCloud` client from `@anthropic-ai/google-cloud-sdk`, the SDK for Claude Models on Google Cloud (Anthropic managed). That identifier is the `workspaceId` option, also settable through `ANTHROPIC_GOOGLE_CLOUD_WORKSPACE_ID`. It is required whenever the client derives its base URL, so the messaging script must have it:

```ts
const client = new AnthropicGoogleCloud({
  project: 'my-gcp-project',
  workspaceId: 'wrkspc_...',
});
```

The exception covers organization-level routes: `/v1/organizations/*`, `/v1/compliance/*` and `/v1/user_profiles` need no workspace id. If Rafael's second script calls only those routes, it can leave `workspaceId` out.